In certain Enterprise organizations, Claude Tag may refuse when someone in a Slack channel asks to switch to a particular model, yet the refusal isn't guaranteed, since the check behind it doesn't run every time. Channel sessions use the provisioned agent identity and don't carry the organization's server-managed settings. A one-to-one direct message instead uses the member's own account when that linked Claude account belongs to the organization, and the account gets the restriction. These are the organizations where Claude Tag applies the Claude Code `availableModels` allowlist.